A product manager at a startup has to pick among several AI models for number-heavy work, and polished demos haven't told her which ones get answers right. She is looking for an example of how another team measured this.

Fundamental Research Labs, maker of the spreadsheet tool Shortcut, built benchmarking infrastructure to measure AI performance on spreadsheet tasks. As Anthropic's case study describes it, the benchmark consists of realistic, difficult Excel problems with verifiably correct answers, and models are scored out of 10. When Shortcut first launched, the best models the lab tested scored in the 4-to-5.5 range. Nico Christie, who leads Shortcut, reported that tasks failed roughly 70% of the time with other model providers. The 4-to-5.5 range describes the time of launch, and the failure rate is Christie's report.